**Q: So I've been staring at this all afternoon. My Claude API prompts look basically identical between calls, I set `cache_control`, and caching still isn't kicking in. What tiny things could be breaking it?**

Look for anything that alters the bytes of the rendered prompt ahead of your breakpoint (the block marked with `cache_control`). Claude API prompt caching matches on the exact prefix, so "basically identical" isn't enough. Three typical culprits:

- **A timestamp**, which has a new value on each call.
- **A reordered JSON key**, where the data is the same but the keys come out in a different order.
- **A different tool in the `tools` list**, which is costly because tools render first, ahead of `system` and `messages`.

Each of these changes the prefix bytes and invalidates the cache for every breakpoint at or after the spot where the difference occurs.